An old sensitive value can appear in plan output while an Anthropic Terraform provider resource is partway out of beta: any plan that changes or destroys the resource displays it until the move is applied. The cause is that `sensitive` marks don't survive a change of type in Terraform. Apply the move to the type without `beta_` ahead of other changes, after confirming its plan adds, changes, and destroys nothing. Only a resource whose configuration marks a value as sensitive differs, planning an update with no actual change.